**Q: My understanding is that a Claude Desktop bootstrap response can only push remote MCP servers. Correct?**

No. A bootstrap server is your endpoint that returns per-user configuration, and its `managedMcpServers` entries are not restricted by transport. It can deliver remote `http` or `sse` servers, local `stdio` commands, and the built-in `microsoft365` and `websearch` connectors. A `stdio` entry names a command that runs on the device, so a bootstrap response can start local processes. Connector entries that name a local command or helper apply only after the user approves them.

URLs are still filtered. Claude Desktop drops entries whose server URL or OAuth authorization-server URL is loopback or non-HTTPS, and the desktop log records which keys were dropped and why.